**Q: What happens if the supplier-caused flag comes in with low confidence? Does supplier-quote-request still run?**

It still runs, under a different label. The supplier-caused flag is the inbound payload that can trigger the supplier-quote-request skill in the Claude for Manufacturing plugin, coming from the `root-cause-capa` skill when a quality finding should start a sourcing action. If that flag carries `confidence: low`, Claude is told to proceed as an exploratory alternate-source search and to label the work as exactly that. It must not be presented as a response to an established supplier failure. Separately, the skill requires the flag to be approved already, and it checks that gate instead of assuming approval from the flag's existence.